**Q: I log glasses of water in a widget Claude made on my iPhone. Why doesn't the count show up on my iPad? I assumed it was tied to my account.**

The count lives on the device, not in your account. In Home Screen widgets made with Claude for iOS (beta on the Pro, Max, and Ultra plans), counts, streaks, lists, and anything else you enter are saved on the device where you entered them. They don't sync to another device, and they aren't included in your device's backups.

Local storage doesn't mean the entries can never leave the phone, though. A widget can send them to a site you allowed, to a connected app, or to Claude.